A developer at a landscaping company has written a long handbook that tells Claude how to prepare customer quotes. She plans to package it so Claude can pick it up whenever a quote comes up, and she wonders what separates a useful package from one that gets ignored or misread.

On Claude Platform, this package is an Agent Skill: a `SKILL.md` file of instructions, plus additional files that Claude reads as needed. Good Skills have three qualities. They are concise, they are well-structured, and they have been tested with real usage. Those qualities serve two goals: Claude has to discover the Skill, and it has to use the Skill effectively.

For the quoting handbook, that means trimming it to what Claude does not already know, organizing what remains clearly, and trying it on actual quote requests with each model she plans to use.